A university lecturer running a student innovation club wants to show her members that one person with domain knowledge can produce a prize-winning project on a short deadline. Her students assume that competitive entries need a full team and months of preparation.

She uses the story of TARA, an AI road appraisal tool that converts dashcam footage into an economic appraisal of a road. As told in the description of a Code with Claude session, a transport engineer from Kampala built it alone, with Claude Code, in 6 days for a hackathon. Roughly 500 submissions were entered, and TARA won the Keep Thinking Prize. For her slide she notes the three details exactly: solo, 6 days, and a prize won among about 500 entries.